# Which Claude thinking settings need a beta, and which do not

Thinking is a stable Claude feature on the Claude API, Amazon Bedrock (bedrock-runtime included), Claude Platform on AWS, Claude Models on Google Cloud (Anthropic managed and Google managed) and Microsoft Foundry. It is eligible for zero data retention (ZDR), although restrictions apply to Covered Models. Three options inside the Messages API `thinking` field are still betas, and each has its own identifier.

| Setting | Beta |
| --- | --- |
| `display: "summarized"` | None |
| `display: "omitted"` | None |
| `display: "updates"` | `thinking-display-updates-2026-08-18` |
| `display: "titles"` | `thinking-display-titles-2026-12-01` |
| `block_binding` | `thinking-binding-controls-2026-08-01` |

The `display` field chooses the text that thinking blocks hold, both reasoning blocks and progress update blocks. The two values without a header treat those blocks alike. Under `"summarized"`, both kinds contain summary text, and nothing marks an update apart from reasoning. Under `"omitted"`, both are empty, and a stream carries no thinking text, which lets the answer start sooner.

The two beta values treat the kinds differently. With `"updates"`, reasoning blocks arrive empty while progress update blocks carry summary text. With `"titles"`, a reasoning block holds zero or more thinking titles if the response is streamed, and a progress update block holds at most one title.

`block_binding` is unrelated to display text. It belongs to preserved thinking and can accompany the `"adaptive"` and `"enabled"` thinking types.

An application that avoids betas therefore picks between `"summarized"` and `"omitted"` and leaves `block_binding` out:

```json
{"thinking": {"type": "adaptive", "display": "omitted"}}
```